**MCP tool call timeout error in Claude Code 2.1.310**

The error for a timed-out MCP tool call was changed in Claude Code 2.1.310 for one specific case. It covers a non-interactive session in which the call times out while the MCP server's elicitation, its request for an answer, is still unanswered. The new error tells Claude two things: that no answer came, and that it should not repeat the call.